**Q: I'm following the docx-js.md tutorial from Anthropic's Resume Generator demo. It looks like it expects the library to be on my machine already. Is that right?**

Yes. The tutorial, part of the docx skill in the claude-agent-sdk-demos repository, assumes that the `docx` library is already installed globally. If it is not, install it with:

```bash
npm install -g docx
```

The classes used to build a Word document then come from `require('docx')`. The tutorial's import covers `Document`, `Packer`, `Paragraph`, `TextRun`, `Table`, `ImageRun`, `Header`, `Footer`, `AlignmentType` and `HeadingLevel`, among others. An import of those ten looks like this:

```javascript
const { Document, Packer, Paragraph, TextRun, Table, ImageRun,
        Header, Footer, AlignmentType, HeadingLevel } = require('docx');
```